**Archived a session but the volume hasn't gone**

About 5 minutes is the usual wait for a `/workspace` volume to disappear after a self-hosted Claude Managed Agents session on Kubernetes is archived, which should happen once its turn is over. A session stopped by an error follows the same timing, while a deleted one usually loses its volume within 20 minutes. When volumes linger well beyond that, two causes are worth checking: a server that can't be reached, and an environment key that the server refuses. Either one halts all volume cleanup by the component responsible for it, the dispatcher.